A procurement lead has a shortlist of AI programming assistants and no clear way to rank them. She would like to know what decided the matter for a company that compared several.

Code quality settled it for Classmethod, a Japanese cloud integrator. After evaluating multiple AI agentic coding solutions, it chose Claude Code because, in its words, "the quality of the generated code was significantly superior to that of other products." That comparison is Classmethod's own judgment from its evaluation.

Classmethod also ran an initial pilot. According to Anthropic's customer story, Claude Code showed exceptional accuracy and faithfulness to instructions during that pilot, and generated practical code optimized for Classmethod's specific technology stack. The procurement lead therefore has three qualities she could examine in her own trial: accuracy, adherence to instructions and fit with the team's stack.